**Q: Since my app calls Claude Opus 5.6 straight from the phone with App Attest, with no backend in between, I take it nothing gets stored anywhere?**

That isn't the case. Claude Opus 5.6 is a Covered Model, as is Claude Fable 5.2, and Covered Models require 30-day data retention. When an iOS or macOS app authenticated with App Attest calls one through the Claude API, Anthropic retains both the request and the response. The retained request includes the earlier messages that it contains, so it's more than the newest turn of the conversation.

Declare this retention in two places: your app's App Store privacy details and your privacy policy.